**Where in the response object does the fallback credit token live, and what should I pass when it's missing? Using Python.**

Look in `stop_details`. Fallback credit (Claude Platform beta) bills a retry of a refused request on another model at cache read prices. Confirm that the details exist and have the type `"refusal"`, read `fallback_credit_token`, and hand it to the request parameter of the same name:

```python
details = response.stop_details
if details and details.type == "refusal":
    token = details.fallback_credit_token
    response = client.beta.messages.create(
        model="claude-opus-4-8",
        max_tokens=1024,
        cache_control={"type": "ephemeral"},
        messages=messages,
        fallback_credit_token=token or anthropic.omit,
        betas=["fallback-credit-2026-07-01"],
    )
```

When there is no token, `token or anthropic.omit` leaves the parameter out of the request. Such a retry bills at the normal price and would rerun server tools, so skip it if any ran.